# How Claude Code's managed settings reach Cowork (local mode)

Cowork (local mode) means Cowork running as a local session in Claude Desktop. It runs Claude Code on the member's own computer, so Claude Code's managed settings govern Cowork tasks as well as terminal sessions. Administrators who prepare macOS and Windows computers for the HIPAA configuration on a Claude Enterprise plan therefore handle two separate sets of settings: Claude Code's managed settings and the Claude Desktop policy, which a device management tool installs on each computer.

A Cowork task reads only the managed settings that are on the computer: a `managed-settings.json` file, or a Claude Code policy from the device management tool. Server-managed settings never reach a task. Even when an Owner delivers identical keys from claude.ai, each computer still needs the file or the device policy.

Some keys follow their own rules. `cleanupPeriodDays` is read by Claude Desktop and not by the task. With the HIPAA configuration applied, Claude Desktop deletes inactive Cowork tasks after that number of days. The key belongs to Claude Code's managed settings, so even an organization that uses only Cowork delivers it that way and not through the Claude Desktop policy.

The login keys go in the other direction. Claude Desktop signs each task in, so Cowork tasks skip the checks for `forceLoginMethod` and `forceLoginOrgUUID`. For Cowork, `forceLoginOrgUUID` goes in the Claude Desktop policy.

One Claude Desktop policy key cuts the link. When `requireCoworkFullVmSandbox` is `true`, Claude Code runs inside Cowork's virtual machine and doesn't read the computer's managed settings. Only `cleanupPeriodDays` keeps applying to Cowork. An organization that depends on those settings for Cowork leaves that key out of the policy.